**Thinking appeared after a model bump, though we never asked for it**

*Only the model changed, from Opus 4.8 to Opus 5.6. Our Ruby call has no `thinking:` argument at all. Bug?*

It's expected: an absent `thinking` parameter means different things on different versions. On Claude Opus 4.7 and 4.8, omitting it means no thinking. On Claude Opus 5, Claude Opus 5.5, Claude Opus 5.6 and Claude Sonnet 5.6, omitting it is equivalent to sending `thinking: { type: "adaptive" }`.

Your unchanged request therefore runs adaptive thinking on Opus 5.6, where thinking is always on and disabling it returns a 400. Check your Anthropic Ruby SDK response loop, since `.text` raises NoMethodError on a thinking block:

```ruby
message.content.each { |block| puts block.text if block.type == :text }
```